**Command hooks have no controlling terminal on macOS and Linux**

Command hooks, the shell commands Claude Code runs automatically at lifecycle events, execute in their own session on macOS and Linux, without a controlling terminal. As a result, the hook process can't open `/dev/tty`, and it can't send escape sequences directly to the Claude Code interface. Any child processes the hook starts face the same two restrictions.